A developer who wants context compaction in an agent built on the Claude API can get a walkthrough of the compaction primitives and agent patterns found in Anthropic's docs. The example request Anthropic gives for this is "Add context compaction to my agent." It is addressed to Claude and works wherever the claude-api skill, Anthropic's skill for Claude API code, is available.